Where does conversation content go in Claude Desktop on third-party (3P)? It travels to the host that handles model inference for the provider the admin configured, and the corporate firewall must allow that host along with any others the provider needs. For an organization that routes inference through a gateway provider, the host to allow is taken from the URL in the `inferenceGatewayBaseUrl` setting.